**Preparing terminal developers for Claude Code 2.1.336 behind a Bedrock proxy**

Consider developers who sign in to their organization from Claude Code in the terminal, while the Enterprise Admin Console manages the Amazon Bedrock identity provider sign-in configuration for Claude Desktop on 3P. What the administrator does depends on the sign-in flow. If `inferenceIdpAuthFlow` is `broker`, the terminal can't use the proxy until the administrator allows browser sign-in, a procedure that covers the redirect URI as well. With any other flow, one item must be in place before they run Claude Code 2.1.336 or later: a second redirect URI.